Workload Identity Federation on Azure Kubernetes Service (AKS) exchanges a Microsoft Entra token for an Anthropic access token used to call the Claude API. Four Azure-side causes of failure are the most common. The registered issuer URL may differ from the token's issuer. The token may live longer than the issuer record accepts. The federation rule, which lists the claims a token must match, may name the wrong audience. Finally, the rule may use the wrong claim name, and a rule matching on a claim absent from the token never passes.